**Choosing how to pass results you already retrieved**

Suppose an application queries its own search system before it calls Claude, or keeps results cached from an earlier query. Perhaps the text comes from an external search service, or a developer is trying out citations during testing and development. In each case the content exists before the request goes out, so it can travel in the user message itself. The Claude Messages API mechanism for this is the `search_result` content block used as top-level content, which labels text with a source and title for citation. Applications built on Managed Agents must put such blocks in tool results instead.